The Claude Agent SDK demos in the `anthropics/claude-agent-sdk-demos` repository are released under the MIT license. Anthropic describes them as sample code for demonstration purposes and provides them as-is. They show different ways to build AI-powered applications with Claude, and they are intended for local development only, so they should not be deployed to production or used at scale.